Every furniture-rendering job at an interior-design startup gets its own container. The Python developer is sketching a small JSON file to mount into each one, so that the code inside knows which job and session it belongs to.

The file is unnecessary for a `self_hosted` Claude Managed Agents environment when containers are launched through `ant beta:worker poll --on-work`. Inside such a container, `EnvironmentWorker.handle_item()`, which services one already-claimed work item without polling, can be called with no arguments. Each value has a fallback:

- The IDs come from `ANTHROPIC_WORK_ID`, `ANTHROPIC_ENVIRONMENT_ID` and `ANTHROPIC_SESSION_ID`.
- The environment key comes from the worker's own `environment_key`, and after that from `ANTHROPIC_ENVIRONMENT_KEY`.
- The per-session secret comes from `ANTHROPIC_WORK_SECRET`.

Other SDK languages spell the method `.handleItem()` or `.HandleItem()`, with the same fallbacks.